**Three numbers to plan around in a Managed Agents session**

Thirty days from sandbox creation is how long sandbox state lasts in Claude Managed Agents. Five hundred is the ceiling on skills in a single session. Twenty is the highest number of iterations that an outcome, the self-grading loop that decides when work stops, can be given, and three is what it gets when nothing is specified. The setting behind that last pair of numbers is `max_iterations`.